**Q: I inherited a service whose Claude file-handling code mentions `files-api-2025-04-14` everywhere. A teammate told me there's no upgrade path and we have to work it out by trial and error. True?**

Your teammate is mistaken. Anthropic documents migration steps for Claude Files API code that was written against `files-api-2025-04-14`, so there is a defined path to follow. The Files API is the Claude Platform feature for uploading files, downloading them and referencing them in messages.

Search the service for the string `files-api-2025-04-14` to find the code that is affected, then apply the published Files API migration steps to those places.